Every morning, veterinary receptionist Amara asks Claude to bring up the clinic's chore list from a connected task tracker, and every morning she has to approve the same step. She would like that one step to go through unasked.

Each tool of a Claude connector has its own permission, such as **Always allow**, **Needs approval**, or **Blocked**. A tool starts at **Needs approval** unless its connector comes with that tool already allowed, which accounts for the daily question. Amara goes to the connector's tool permissions and sets that tool to **Always allow**, and Claude then skips the question for it.

One exception matters if the clinic is on a Team or Enterprise plan. There, Claude may still ask before using a tool that can make changes, even at **Always allow**, unless an admin allows it.